A dispatcher at a towing firm wants a tool that starts from an entry in the call history, shows the message the caller left and saves the recording. The contractor building it assumes three steps will mean three separate permissions.

One scope name covers them, according to the granular scopes reference in the Zoom plugin, a partner-built Claude plugin in Anthropic's knowledge-work-plugins repository. A scope is the OAuth permission string tied to an API endpoint. Three Zoom Phone endpoints share `phone:read:voicemail`: "Get voicemail details", "Get user voicemail details from a call log" and "Download a phone voicemail". Each of the three is also listed with the suffixed forms:

```
phone:read:voicemail
phone:read:voicemail:admin
phone:read:voicemail:master
```

Downloading has no scope of its own in the table. The contractor can plan on this single read scope for both detail lookups and the download.